**Q: I spotted a "docx" skill while browsing Anthropic's agent demos on GitHub. Where exactly does it live, and what is it for?**

It ships with the resume-generator demo in the repository anthropics/claude-agent-sdk-demos, at `resume-generator/.claude/skills/docx/SKILL.md`. The file gives Claude instructions for working with Word documents in the .docx format: creating new ones, editing existing ones and analyzing their contents. Its description lists support for tracked changes, comments, formatting preservation and text extraction, and names creating documents, modifying content, working with tracked changes and adding comments as occasions to use it. The skill's license is marked proprietary, and the header points to LICENSE.txt for the complete terms. The demo around it researches a person through web search and produces a one-page resume as a .docx file.